**Q: Mid-session, Claude Code crashed with "oh no: Bun has crashed". It had installed fine and was running, so what could that be about?**

When Claude Code shows `oh no: Bun has crashed` or `Bus error` while a session is running, the fix is to keep the executable readable. The executable is the Claude Code program file itself.

The timing sets these two messages apart from binary errors such as `Illegal instruction`, which points to an architecture or CPU instruction set mismatch, or `Error loading shared library`, which points to the wrong binary variant. For a `Bus error` or Bun crash during a running session, make sure the executable remains readable.